# Questions and answers: finding the right Claude Code plugin command

**Which command tells me what a plugin contains and what it costs in tokens?**
Run `claude plugin details <name>` from your shell against a loaded plugin. It prints a component inventory and a projected token cost. Either `formatter` or a qualified id such as `formatter@my-marketplace` works as the argument, and the qualified form is the one to use when two marketplaces offer the same name.

**Can I see which tools a plugin pre-approves?**
Yes. The `Permissions` section of the `claude plugin details` report lists tools pre-approved by the plugin's skills and commands, the shell commands they run, and hook commands. Expect the section only on Claude Code v2.1.349 or later with feature-flag fetching.

**What does an ID ending in `@builtin` mean?**
It identifies a plugin that is built into Claude Code. When you pass such an ID to `claude plugin details` and Claude Code can't find it, the reply is:

```text
Plugin "<name>@builtin" not found. To see the built-in plugins, run `claude plugin list`, or /plugin in a session.
```

**How do I check which of a plugin's own options are set?**
Use `claude plugin configure` with the full `name@marketplace` id, on Claude Code v2.1.285 or later. It shows the `userConfig` options that the plugin's manifest declares, and it can save new values from stdin.

**Where do I change settings for an MCP server that ships inside a plugin?**
Those settings go through `claude plugin install --config` in the shell, or through the **Configure** item in the `/plugin` panel inside a session.